`JWT_BEARER` is the constant in the Python examples for Sign in with Claude (Claude Platform, beta) that holds the type of a client assertion. The assertion is a short-lived JSON Web Token (JWT) issued by your identity provider and used to authenticate the app. It is sent as `client_assertion`, alongside `client_assertion_type`. Its `aud` claim must be the **Expected audience** found on the app's **Client authentication** tab.

```python
JWT_BEARER = "urn:ietf:params:oauth:client-assertion-type:jwt-bearer"
```